In Hana's travel-planning chat, Claude sometimes shows a card with a few multiple-choice questions. Users can close the card and write something like "Forget hotels for now, let's talk about flights." That text answers none of the questions, and Hana needs somewhere to put it.

The Claude Agent SDK's reply to `AskUserQuestion`, the tool behind Claude's clarifying questions, accepts an optional `response` field. It holds a freeform reply the user typed instead of answering the structured questions. Hana's `canUseTool` callback returns it in the updated input, here in TypeScript:

```typescript
return {
  behavior: "allow",
  updatedInput: {
    questions: input.questions,
    answers: {},
    response: "Forget hotels for now, let's talk about flights."
  }
};
```

She sets `response` only in this situation, where her UI lets the user dismiss the question card and type a general reply. Text that answers one specific question goes in `answers` under that question's text.